A junior analyst has three valuation methods finished and wants a single picture showing where each method's price range sits against today's share price. Task 4 (Chart Generation) of the initiating-coverage skill, part of the equity-research plugin in Anthropic's anthropics/financial-services GitHub repository, starts that picture by pulling valuation ranges out of the Task 3 valuation. The ranges feed the football field chart, which draws one horizontal bar per method.

```python
valuation_methods = ['DCF Analysis', 'Trading Comps\n(NTM)', 'Precedent\nTransactions']
valuation_low = [48, 45, 52]
valuation_high = [62, 57, 66]
current_price = 50
target_price = 55
```

The three lists run in parallel, so the first low and first high both belong to DCF Analysis. These numbers are sample data; the analyst's real figures come from the Task 3 valuation, which must be complete before Task 4 begins.